Nobody watches the nightly pipeline at Ravi's publishing company. He worries about what happens at 3 a.m. if the agent reaches for a deployment tool he never approved: will it run, or will the job sit waiting for a yes that no one is awake to give?

Claude Code's `dontAsk` permission mode avoids both outcomes. With it, any call that would otherwise prompt is denied, so a deployment tool missing from the allowlist is refused and the job never waits for an answer.

```bash
claude -p "Call status and summarize the result." \
  --allowedTools "mcp__deploy-staging__status" \
  --permission-mode dontAsk
```

Here an attempt to call `mcp__deploy-staging__release` would be refused. There is one exception for Ravi to remember: `dontAsk` mode still runs a call that a `PreToolUse` hook approves, even when that tool is off the allowlist.